**Q: My network team wants to know what to prepare before I deploy an MCP tunnel for Claude Enterprise. We have an egress firewall, a forward proxy and an IP allowlist. What do I tell them?**

Give them one item for each. The firewall must permit DNS, plus outbound connections on TCP 443 to the hostnames that the tunnel requires. The forward proxy has to be set up for the tunnel first, ahead of the Docker Compose deployment; you can skip that if it's already done for this install, or if you're following the Add a host procedure, which copies the first host's files. For the organization's IP allowlist, the egress address of the deployment or of its forward proxy must be on it. An Owner of the Claude Enterprise organization makes that addition, so have the network team pass the address along.